# Annotated trace: one conversation routed across four Claude models

A coding product on the Claude Messages API routes each turn to a different model. The question at every hop is whether the new model can read the earlier `thinking` blocks, the response blocks that hold a model's reasoning. The client sends the complete history on every request.

**Turn 1, Claude Opus 5.5.** The model plans a refactor and produces thinking blocks.

**Turn 2, Claude Sonnet 5.6.** The reasoning from turn 1 survives. Claude Sonnet 5.6 reads thinking blocks from Claude Opus 5.5, Claude Opus 5, and Claude Sonnet 5.5. Had the router picked Claude Sonnet 5.5 here, the plan's reasoning would have been unreadable, because that model can't read blocks from Claude Opus 5.5 or Claude Opus 5.

**Turn 3, Claude Sonnet 5.5.** The API drops the blocks that Claude Sonnet 5.6 wrote in turn 2 from this request. It does so for any target model except Claude Opus 5.6.

**Turn 4, Claude Sonnet 5.6 again.** The turn 2 blocks are readable once more, because the client kept them in the history and kept sending them.

**Turn 5, Claude Opus 5.6.** Claude Sonnet 5.6's blocks carry over. Claude Opus 5.6 is the only other model they carry over to.

**Turn 6, Claude Sonnet 5.6.** The reasoning Claude Opus 5.6 produced in turn 5 is not kept. The link between these two models runs one way: from Claude Sonnet 5.6 up to Claude Opus 5.6, and not back down.